**Worked example: filing tickets from error logs with MCP code mode (TypeScript)**

The task is to find the past hour's error logs and file one ticket per unique error. With programmatic tool calling ("code mode") in a Model Context Protocol (MCP) host, the model writes code that calls tools, a sandbox implemented by the client runs it, and only the final result returns to the model.

First, the host reads each server's tool definitions and generates typed functions from the arguments and the optional `outputSchema`. Where that schema is present, return types can be precise, as with `LogEntry`:

```typescript
interface LogEntry {
  timestamp: string;
  message: string;
  level: string;
}

function logging_getLogs(input: {
  level: "error" | "warn" | "info";
  since: number;
}): Promise<{ entries: LogEntry[] }> {
  return mcp.callTool<{ entries: LogEntry[] }>("logging_getLogs", input);
}
```

A matching `ticketing_createIssue` function is generated from the Ticketing server's schema. Second, the model writes one script against these functions:

```typescript
const logs = await logging_getLogs({
  level: "error",
  since: Date.now() - 3600000,
});

const uniqueErrors = new Map<string, LogEntry>();
for (const log of logs.entries) {
  if (!uniqueErrors.has(log.message)) {
    uniqueErrors.set(log.message, log);
  }
}

for (const [message, log] of uniqueErrors) {
  await ticketing_createIssue({
    title: `Error: ${message}`,
    body: `First seen: ${log.timestamp}`,
    priority: "high",
  });
}

console.log(
  `Filed ${uniqueErrors.size} tickets from ${logs.entries.length} error logs`,
);
```

Deduplication happens in the `Map`, inside the sandbox, and the script ends with a single summary line. Under direct tool calling, where each full result flows back into context, thousands of log entries would have passed through the model.